**Why is my Claude agent slow when every single call looks fast?**

*Asked by a developer new to agents:* My tool-using agent on the Claude API takes ages per task, but no individual request stands out. Where is the time going?

**Answer:** Count the model calls per task. In a multi-turn agent, that count is often the dominant latency term. Each call pays its own time to first token (TTFT), the wait between sending a request and receiving the first piece of output. A task with many turns pays that wait many times over, even when each wait looks modest alone. The fixes at the agent-loop level come in two forms: make fewer calls, or make calls overlap so that their waits run side by side. Test any such change on your eval.